**Review comments on a team onboarding draft: Claude Code extension**

A teammate drafted these lines for new hires:

```
1. You can only get the Claude Code extension through an install link.
2. Our editor is built on VS Code but isn't VS Code or Cursor,
   so there is nowhere to get it.
3. Anthropic audits the marketplaces, so they are vetted.
4. To see what Claude changed, you have to leave the editor.
```

**Line 1.** Install links exist for VS Code and Cursor, but they are not the only way. Searching for "Claude Code" in the editor's Extensions view also finds the extension.

**Line 2.** Please replace this. Other editors built on VS Code can get the Claude Code extension from Open VSX, an extension marketplace, at https://open-vsx.org/extension/Anthropic/claude-code.

**Line 3.** This is wrong and should not ship. What Anthropic does is submit extensions for publication to the Visual Studio Marketplace and the Open VSX Registry. The marketplaces themselves are third-party software that Anthropic doesn't endorse, maintain, or audit, and that applies to Open VSX too.

**Line 4.** The extension lets you review Claude's plans and its edits in the editor. Add a note for new hires: by default on v2.1.283 or later, conversations start in auto mode, where Claude makes an edit without asking. Anyone who wants to approve each edit first should switch to Manual mode.